The Claude for Open Source Program gives a complimentary Claude Max subscription that ends once the 6-month period is over. Anthropic sends the participant an email before the end arrives. What follows depends on the account's earlier status. A participant who had a paid plan sees it resume at the prior plan and rate unless they cancel, and anyone else returns to the free plan.